**Q: I assumed a huge `max_tokens` on a plain, non-streaming call was harmless as long as I'm willing to wait. Is there a real reason to avoid that with the Anthropic TypeScript SDK?**

Yes, and the reason is the network between you and the Claude API. For a non-streaming request, the API sends the response headers only when the response is complete. Some networks might drop connections that sit idle for a certain period. If that happens, your request can fail or time out without ever receiving a response from Anthropic.

So patience on your side doesn't remove the risk. Avoid a large `max_tokens` value unless you stream, and consider the streaming Messages API for longer-running requests. In the TypeScript SDK, `client.messages.stream()` followed by `finalMessage()` still gives you the complete message.